The Rivet Team Chat standup bot, as outlined by the rivet-sdk skill in the partner-built Zoom plugin of anthropics/knowledge-work-plugins, runs in three steps. First, a slash command enters the chatbot webhook. Second, the bot queries channel and member lists through Team Chat endpoints. Third, it posts or updates interactive message cards. The scenario builds this flow on the Rivet modules `ChatbotClient` and `TeamChatClient`.